Overnight, the Java service that writes snow reports for a ski resort with Claude began behaving differently, and the on-call engineer had only the packaged JAR and a shell. Could she get log output from the client library without editing code?

The Anthropic Java SDK switches its logging on through an environment variable named `ANTHROPIC_LOG`. Setting it to `info` enables logging:

```bash
export ANTHROPIC_LOG=info
```

If those logs are too sparse for the problem at hand, the value `debug` makes them more verbose:

```bash
export ANTHROPIC_LOG=debug
```

Because the switch lives in the environment, she can export it in the shell and relaunch the same JAR. A reasonable order is `info` first, then `debug` when more detail is needed.